A developer supporting a finance team reviews a rule that uses one asset condition and one account, and wonders what belongs in all the other slots. The tres-erp-rule-suggestions skill, part of the TRES Finance plugin for Claude Code, settles this for `upsertRule`, the input that applies a rule on Tres Finance: all unused filter fields should be empty arrays, and all unused account fields should be null.

An excerpt of an inventory-only rule:

```json
"accounts": {
  "inventory": {"name": "Digital Assets", "value": "uuid", "type": "asset"},
  "income": null,
  "expense": null
},
"filters": {
  "wallets": [],
  "senders": [],
  "tags": []
}
```

The skill's full example also sets `isInternalTransfer`, `fromDate` and `toDate` to null. Its `rules.json` file follows a different convention and includes only the condition keys that have values.